Evaluating CAD variants is left to an analysis tool or a person, who returns results that `trade-study-report` goes on to consume. To do that work, the evaluator receives a variant manifest plus a generation report explaining the successes, the failed regenerations with their reasons, and the skipped variants with theirs. Together these form the handoff package of design-space-explore in Anthropic's Claude for Manufacturing plugin, a skill that performs no analysis itself and makes no trade study decisions.